**Pull request: budget allocator for our Claude API latency search (Python)**

This adds a helper that decides which stages of a measured latency search (many changes compared on our eval) the budget can fund.

```python
STAGES = [
    "single-request, log and count routes (caching first)",
    "quick first pass over model configurations",
    "first full pass of configurations still in",
    "later passes of those configurations",
    "changes measured alone, by expected saving",
    "combinations",
]

def allocate(remaining, full_pass, removal_round, price):
    reserve = full_pass + 2 * removal_round
    directions_only = remaining < reserve
    spendable = remaining if directions_only else remaining - reserve
    funded = []
    for stage in STAGES:
        if price[stage] > spendable:
            break
        funded.append(stage)
        spendable -= price[stage]
    return funded, directions_only
```

**The reserve.** It pays for the final re-run, which is one fresh full pass, and for two rounds in which each kept change is removed once. It comes off the top, so a shortfall trims the plan first.

**The `break`.** Spending follows the order in `STAGES` and stops where the money ends. A cheap later stage does not jump the queue, and combinations (sets of changes switched on together) are funded last.

**`directions_only`.** When the budget can't reach a final re-run, we say so at the start. The report then gives directions with rough sizes, separates solid ones from hints, and prices what settling each would take.

**Filling `price`.** Fetch the current Models Overview and Pricing documentation first. Before any run, derive a range from token counts in our logs or code and label it an estimate. Once the baseline (the current setup) has run, use its measured cost per request, and price every other configuration from about twenty requests across the task types, read only for API acceptance, tokens and seconds.